# Pull request: prepare the research agent for Claude Sonnet 5.6

**Scope:** Python agent loop on the Messages API, currently running Claude Sonnet 4. Target model: `claude-sonnet-5-6`.

## Commits

**1. Retire tools with a `tool_removal` block.** We used to delete the search tool from `tools` after the gathering phase. On Claude Sonnet 5.6 that counts as an edit to earlier turns, and even when no error comes back, the model might go on calling the tool. The block is in beta, as is changing tools mid-conversation. The model also accepts system messages partway through a conversation.

**2. Protect results from context editing.** The agent uses `clear_tool_uses_20250919` to clear old tool results. Claude Sonnet 5.6 receives no advance warning, unlike Claude 5.5 and earlier models, so it might repeat a fetch. Both it and Claude Sonnet 5.5 can invent values that were cleared. A new test confirms that the figures needed for the final report are still available.

**3. Parse tool arguments as JSON.** Escaping can differ from Claude Sonnet 4.5, Sonnet 4 and Haiku 4.5. String values also retain trailing newlines, which Claude Sonnet 4 did not, so our exact-match lookup now trims them:

```python
import json

def source_key(raw_json: str) -> str:
    return json.loads(raw_json)["source_id"].rstrip("\n")
```

Here `source_id` is a parameter of our own tool.

**4. Replace the progress display.** A thinking summary from Claude Sonnet 5.6 arrives only after the reasoning finishes, so streaming it no longer indicates progress. The interface now shows an elapsed-time counter. Thinking titles, in beta, are the alternative.

## Reviewer note
Our client waits for text, so please check its timeout handling during thinking. LiteLLM users need the same precaution.